Who made the integration that lets Claude work inside an open Blender scene? The developers of Blender built it themselves, and it came out under the Claude for Creative Work release. It is called the Blender connector, and Claude Desktop users can find it by browsing connectors and searching for Blender.